**Q: What do calls to the GitHub script look like in the claude-code repo's duplicate finder?**

The dedupe command, `.claude/commands/dedupe.md` in anthropics/claude-code, gives Claude four examples of `./scripts/gh.sh`, the script it is told to use for interacting with GitHub:

```
./scripts/gh.sh issue view 123
./scripts/gh.sh issue view 123 --comments
./scripts/gh.sh issue list --state open --limit 20
./scripts/gh.sh search issues "query" --limit 10
```

The first line views an issue, here number 123. Adding `--comments` views that issue with its comments. The third line lists issues, using `--state open` and `--limit 20`. The last one searches for issues, with "query" as the search text and `--limit 10`.